After an acquisition, an insurance brokerage's integration engineer tries to read Claude's configuration in the acquired firm's Slack workspace. The workspace plainly exists, since he is chatting in it, yet his requests come back `404`.

Ownership explains it. In the Claude Tag API, a beta available only to Claude Enterprise organizations, your organization owns a Slack workspace and its channels while a connection between them is active. An organization owner makes that connection in claude.ai.

A workspace or channel that you don't own returns the same `404` as one that doesn't exist, so the status code can't tell him which case he has hit. He should ask one of the brokerage's organization owners to connect the acquired workspace in claude.ai. His error message should also name both possibilities, "missing or not owned by this organization", instead of reporting that the workspace was deleted.